**My wait for `session.files_synced` never ends**

*Self-hosted Claude Managed Agents. I loop until I see `session.files_synced` after each turn, and sometimes the loop hangs forever. I thought every turn sent one.*

Not every turn does. The event marks the end of copying a turn's outputs, and when a turn changed no outputs, it never arrives. Cap the wait, for example at 5 minutes.

Treat a timeout carefully, since it doesn't prove there was nothing to copy. The server could still be working through the outputs. Because deleting a session deletes its outputs, confirm that you have each file before you delete it. This event is in preview and requires the `self-hosted-files-2026-12-09` beta.